**Test setup** is the gate that a customer-owned storage bucket must clear before any workspace can use it for Enterprise Frontier Safeguards (EFS, beta) on Claude Platform on AWS. You connect the bucket through the Claude Console's **Connect storage** dialog, which prefills **AWS account ID** with the ID of the AWS account where you signed up. That default isn't binding. To create the bucket in some other AWS account, replace the prefilled ID with that account's ID; workspaces still can't use the bucket until the test passes.